Claude 3.5 Sonnet, acting as judge in the recorded run of the Claude Cookbook's retrieval augmented generation (RAG) guide (July 2, 2024), graded answers on substance. It accepted a generated answer whose wording, formatting or level of detail differed from the reference answer, provided no critical information was missing or contradicted. A critical factual error produced a failing grade. One generated answer claimed that Claude 3.5 Sonnet and tool use both became generally available on June 20, 2024, and the judge marked it incorrect because tool use had been released separately on May 30, 2024.